**Does every proxy option work from Helm values when deploying an MCP tunnel, or are some off limits? I wanted to store the TLS files at a different path.**

Fields under `gateway.config.*` in Anthropic's chart pass through to the proxy configuration file, so that is where tuning happens. The usual candidates are `upstream.allowed_ips`, `log_level` and `upstream.tls`.

Three fields are exceptions, and your plan hits two of them. The chart always sets `listen_addr`, `tls.cert_file` and `tls.key_file`, so values you supply for them in `gateway.config` have no effect. Note that `upstream.tls` is a different field from those two and remains adjustable. MCP tunnels on Claude Platform are in research preview.